**This table** is one of the files in the **Download CSV** menu on the Claude for Government tenant **Analytics** page, which is in beta in the tenant admin portal. It exports the table that the administrator loaded, up to 50,000 rows, and it is for date ranges of up to 31 days. One exception applies: if the loaded table has one row per organization, the menu leaves **This table** out, and the **By organization** file has those rows.